**How does an Anthropic federation rule know that a token came from my particular Okta service app, and what are my options?**

A federation rule, which maps incoming tokens to a service account for Claude API Workload Identity Federation, has two ways to do it.

One is the `sub` claim, which Okta sets to the app's Client ID under `client_credentials`. Put that ID in `match.subject_prefix`:

```json
"match": {
  "subject_prefix": "0oa1b2c3d4e5f6g7h8i9",
  "audience": "https://api.anthropic.com"
}
```

The other is custom claims. Add a claim to the access token in the Okta authorization server's **Claims** tab, then match on it instead, using either the rule's `claims` map or a Common Expression Language (CEL) `condition`.